An engineering manager at an insurance firm asks her team to justify, agent by agent, what should happen to each subagent behind their claims assistant. The Verdicts section of the `skill/templates/PLAN.md` template in Anthropic's single-agent-loop-kit gives that justification a shape. It is a table with one row per agent:

```
| Agent | Verdict | Why, in one sentence | Evidence | Confidence |
| --- | --- | --- | --- | --- |
```

Each verdict carries a short reason, the evidence behind it and how confident the team is. Under the table is a list of the glue that goes away as subagents fold, which the template names as routers, classifiers, planners and context passing. In the kit, folding means turning a subagent into a skill and tools in the main agent. Agreeing the verdicts with the person marks the end of step 0.